# One Run or Many Runs: Comparing the Tools in testdino-runs

The testdino-runs skill, shipped with the TestDino plugin in the GitHub repository anthropics/claude-plugins-community, includes five tools for automated test results, and its preferred flow adds `health` for cases where the `projectId` is unknown. The five differ in what they look at and in when the skill tells Claude to use them.

| Tool | Use that the skill gives it |
|---|---|
| `list_testruns` | Finding the relevant run |
| `get_run_details` | Looking at one specific run |
| `list_testcase` | Deeper failure analysis |
| `get_testcase_details` | Deeper failure analysis |
| `debug_testcase` | Historical debugging context for a failing test |

**Finding versus opening.** `list_testruns` and `get_run_details` divide on whether the run is already identified. When the user does not know the exact run ID or counter, the skill has Claude start with `list_testruns`. `get_run_details` concerns a single run.

**Snapshot versus history.** The skill contrasts a single-run snapshot with analysis across historical runs. It reserves `debug_testcase` for a user who wants root-cause analysis and recommendations drawn from past runs, and not only a picture of one run.

The four requests that the skill names as good fits show both distinctions. Showing failed runs on a branch is a matter of finding runs. Summarizing one test run stays within a single run. Debugging a failing testcase with history is the cross-run case that matches `debug_testcase`. Inspecting flaky tests, meaning tests with inconsistent results, is the remaining request, and the skill lists it without tying it to one particular tool.